"A daily briefing that pulls live data is worth ten generic productivity tools," according to a HubSpot product director who places the leverage of AI in access rather than in the model alone. The access in question covers Slack, transcripts, Calendar, an issue tracker and Gmail. For that reason Daniel Jacobson, Director of Product Management for Developer Products, advises setting up connectors ahead of any time spent on prompts. This "connect everything" rule was the second of Jacobson's three tips for teams starting with Claude Cowork.